A `with client.messages.stream(...) as stream:` block is how the Anthropic Python SDK opens a Claude Messages API stream for live text output. The client comes from `anthropic.Anthropic()`. In this example the call passes `max_tokens`, `messages` and `model`, and a loop over `stream.text_stream` inside the block prints each fragment of text as it arrives.

```python
client = anthropic.Anthropic()

with client.messages.stream(
    max_tokens=1024,
    messages=[{"role": "user", "content": "Hello"}],
    model="claude-opus-5-6",
) as stream:
    for text in stream.text_stream:
        print(text, end="", flush=True)
```